**An MCP tool span with no tool name**

In a Managed Agents trace, an MCP tool span whose name lacks the tool name is what you get when the connection to the MCP server fails. Ordinarily the tool's name follows the prefix. The same span type records MCP connector tools on the Claude Messages API, plus MCP helper tools that the Anthropic SDK's Messages tool runner or session tool runner executes. Its OpenTelemetry name pattern is `anthropic.mcp_tool_use <tool>`.